**Q: I assume any shared state in a Zoom App means standing up my own server. True?**

No. The Collaborate mode guide in the Zoom plugin for Claude, part of Anthropic's `knowledge-work-plugins` repository, includes an SDK message passing pattern that needs no server. Every participant's app calls `zoomSdk.connect()`, and an `onConnect` listener signals the connection to other instances of the app. State then goes to all connected instances by direct peer messaging with `zoomSdk.postMessage()`:

```javascript
await zoomSdk.connect();

zoomSdk.addEventListener('onConnect', () => {
  console.log('Connected to other instances');
});

async function broadcastState(state) {
  await zoomSdk.postMessage({
    payload: JSON.stringify({ type: 'state-sync', data: state })
  });
}
```

The other instances receive these messages through the Zoom Apps SDK's `onMessage` event.